A new Claude model has come out, and your agent needs to know whether it can answer slow tool calls with `status: "running"` on that model. A model without support returns a 400 error for such a request, so it helps to find out first. On the Claude API, look the model up through the Models API, where support for async tools is reported in `capabilities.async_tools.supported`. The check works in code, ahead of any Messages API request.